**Q: Reading events from Claude Managed Agents, I see `evaluated_permission` and `evaluation`. What feature do those belong to?**

Both are event fields tied to permission policies. Claude Managed Agents has three policy types:

- `always_allow`
- `always_ask`
- `auto`

The `auto` type has three possible outcomes, so code that handles these events should not be written as a two-way branch without checking what the three are. Policies support per-tool config, meaning you can look at the setting tool by tool when working out why an event says what it does.

The Permission Policies page of the Managed Agents docs on platform.claude.com describes the three `auto` outcomes, the two fields, and policies on custom tools.